**One of our sessions behaved as if the agent's settings didn't exist. The only thing special was a `model` override containing just an ID. What did we lose?**

Everything else in the agent's `model` object, for that session. In Claude Managed Agents, a per-session `model` override replaces the agent's object in full and doesn't merge with it. Suppose the agent stores:

```json
{"id": "claude-opus-5-6", "effort": "high", "inference_geo": "us"}
```

and the override's `model` object is:

```json
{"id": "claude-opus-5-6"}
```

That session runs at the model's default effort level, since the override has no `effort`. It also has no geography pin, since omitting `inference_geo` clears the agent's pin for that session. Its model requests then follow the workspace's default inference geo at the time each is served.